A typo slipped into the token URL for a hotel chain's booking MCP server, which Claude Enterprise reaches through an MCP tunnel. The developer asks the organization's Owner to open the connector and fix one character.

That edit isn't possible. Values in the **Tunnel OAuth configuration**, the connector setting that holds the OAuth URLs, are fixed once the Owner adds the connector. The fix is to remove the connector in claude.ai under **Organization settings > Connectors** and add it again with the corrected URL. Removal has a cost: each member must connect again.

The same removal applies when a team first adopts the setting. If the MCP server already has a connector, the Owner removes that one before adding a new connector with the setting on. Checking every value before handing it to the Owner avoids a second round of reconnecting.